**`permission_policy` in a custom tool definition**

`permission_policy` is accepted on custom tools in Claude Managed Agents (beta). Set to `{"type": "auto"}`, it has the server check each call to that tool:

```json
{
  "type": "custom",
  "name": "get_weather",
  "description": "Get current weather for a location",
  "input_schema": {
    "type": "object",
    "properties": {
      "location": { "type": "string", "description": "City name" }
    },
    "required": ["location"]
  },
  "permission_policy": { "type": "auto" }
}
```

Your code is what executes a custom tool, so it should run only the calls that are allowed. Java and PHP name the field `permissionPolicy`, and C# and Go name it `PermissionPolicy`.